Remote MCP (Model Context Protocol) servers are hosted on the internet and can be reached from any MCP client with an internet connection, without installation on each device. That makes them ideal in three situations: web-based AI applications, integrations that emphasize ease of use, and services that require server-side processing or authentication. Local MCP servers, by contrast, need installation and configuration on every machine.